Claude follows three steps when it creates a company digest from connected workspaces such as Slack, Gmail and Google Drive. It reads across all the channels, filters them for important discussions, and organizes the updates into topic-based sections. What the user receives is a clear summary of events, so there is no need to piece information together from various messages.